To fetch an event by its ID from a Ticket Tailor box office account, the tool that matches by name is `event_by_id_get`. Work on an event series has its own group: `event_series_create` for creation, `event_series_delete` for deletion, and both `event_series_get` and `event_series_by_id_get` for retrieval. All five appear in the tool list of the Ticket Tailor plugin in the Claude marketplace.